Aisha co-owns a cleaning company and rebuilds the same revenue spreadsheet every week. She also wants a short overview before Monday's first call.

Three skills in the Small Business plugin for Claude address this. With `report-builder`, Aisha describes a report in plain English, and Claude builds it from any data source and saves it so she can rerun it anytime. `/report-pack` runs her saved reports on a schedule and adds a quick business snapshot for context, by running `report-builder` and `business-pulse`. For the overview, `/monday-brief` runs `business-pulse` and `report-builder` and delivers a single page to start the week. That page covers cash, sales, pipeline, her calendar, and the one thing that most needs her.